An observatory's volunteer programmer has been zipping up the telescope-scheduling code and looking for somewhere to upload it so an agent can work on it. The code already lives on GitHub, and Claude Managed Agents can mount it from there as a session resource. In the Java SDK, where Managed Agents sits under `client.beta()`, the repository is declared inside `SessionCreateParams`, and the mount happens when the session is created:

```java
var session = client.beta().sessions().create(SessionCreateParams.builder()
    .agent(agent.id())
    .environmentId(environment.id())
    .asyncTools(BetaManagedAgentsSessionAsyncToolsEnabledParams.builder().build())
    .addVaultId(vault.id())
    .addResource(BetaManagedAgentsGitHubRepositoryResourceParams.builder()
        .url("https://github.com/org/repo")
        .mountPath("/workspace/repo")
        .authorizationToken("ghp_your_github_token")
        .build())
    .build());
```

The agent has to exist before any session does. It is created once with `client.beta().agents().create`, its ID is stored, and later sessions refer to that ID. The vault attached above holds the GitHub MCP credential.